**Briefing: how the merger-model skill builds pro forma EPS**

*Subject:* Step 4 of the merger-model skill, part of the investment-banking plugin in Anthropic's repository anthropics/financial-services.

*What is calculated.* Claude computes pro forma earnings per share (EPS), meaning EPS as if the deal had been completed, separately for Year 1, Year 2 and Year 3. The table has Standalone, Pro Forma and Accretion/(Dilution) columns.

*How net income is assembled.* Pro forma net income starts from acquirer net income and target net income. Four adjustments follow, each after tax: synergies, foregone interest on cash, new debt interest and intangible amortization. Below net income come pro forma shares, pro forma EPS and the accretion/(dilution) percentage measured against standalone.

*Financing effects to remember.* The skill warns against leaving out two items. Cash spent on the deal no longer earns interest income, and debt raised for the deal brings new interest expense. The tax rate applied to these interest adjustments and to synergies should match the acquirer's marginal rate.

*Synergy timing.* According to the skill, Year 1 is often only 25-50% of run-rate synergies (their full annual level), and it describes phase-in as critical.

*Which EPS to report.* Both GAAP EPS and adjusted (cash) EPS are always to be shown where relevant. Purchase price allocation, the assignment of the price paid to the assets acquired, must be included, since goodwill and intangible amortization matter for GAAP EPS.